**Where are the token counts and the reply text in a Messages API response?**

*I want to log token usage and the answer for each Claude call. Where do those live in the response?*

Token counts are under `usage`, as `input_tokens` and `output_tokens`. The reply is in `content`, an array of blocks. A response from `claude-opus-5-6` looks like this:

```json
{
  "id": "msg_01XFDUDYJgAACzvnptvVoYEL",
  "type": "message",
  "role": "assistant",
  "content": [{"type": "text", "text": "Hello!"}],
  "model": "claude-opus-5-6",
  "stop_reason": "end_turn",
  "stop_sequence": null,
  "usage": {"input_tokens": 12, "output_tokens": 6}
}
```

The other fields are worth logging too. Each response has an `id`, a `type` of `"message"`, a `role` of `"assistant"`, the `model`, a `stop_reason` (here `"end_turn"`) and a `stop_sequence` (here `null`).